**The Legacy label in the organization Analytics API**

`usage_report`, `user_usage_report`, `cost_report` and `user_cost_report` are the four token-usage and cost report endpoints marked Legacy in the Claude platform's beta organization Analytics API. All four sit under `/v1/organizations/analytics/`:

```
GET /v1/organizations/analytics/usage_report
GET /v1/organizations/analytics/user_usage_report
GET /v1/organizations/analytics/cost_report
GET /v1/organizations/analytics/user_cost_report
```

In order, they return token usage over time, per-user token usage, cost in USD over time and per-user cost in USD. The by-dimension cost endpoint, `/v1/organizations/analytics/cost`, has no Legacy label.